**I've seen two TLS failures on Anthropic MCP tunnels, one ending in "unknown certificate authority" and one in "bad certificate". Do they mean the same thing?**

They point to different certificates. An MCP tunnel built with the mcp-tunnels plugin's `/create-docker-mcp-tunnel` command uses a certificate authority (CA) that you register in the Claude Console, plus a server certificate for the proxy.

`tls handshake failed ... unknown certificate authority` means the CA is not registered on that tunnel or was revoked. Re-upload `data/ca.crt` in the Claude Console.

`tls handshake failed ... bad certificate` means the server certificate is the problem: its subject alternative name (SAN) does not match `*.<tunnel-domain>`, or it has expired. Regenerate the server certificate with the correct `TUNNEL_DOMAIN`.